Employees at a translation agency paste screenshots into a shared folder to show which Claude courses they have signed up for, and a developer has been asked to replace the folder with a proper screen in the project-staffing tool.

The Admin API already holds this information as Claude Academy enrollments. An enrollment records one member's standing in one course, and a single call lists them:

```http
GET /v1/organizations/academy/enrollments
```

Two rules shape what the screen can show. The list covers only current members, and only enrollments that count toward the agency's organization, so a translator who is no longer a member won't appear. A member also has at most one enrollment in each course, which means that the pair of `actor.user_id` and `course_id` identifies a single record. The request needs an Enterprise Admin API key that has the `read:academy` scope.